Looking through files produced by an automated deployment, a developer at a snowplow dispatch service finds certificates and private keys on the company's own machines. He asks whether Anthropic holds copies and whether Anthropic will renew them.

The deployment is an MCP tunnel stack using programmatic access, part of the MCP tunnels research preview on Claude Platform. In this mode the stack fetches the tunnel token through the Tunnels API and generates both the CA and the server certificate locally. It registers only the CA's public certificate with Anthropic, and the private key never leaves the company's environment.

Two duties stay with the dispatch team despite the automation. They must secure the private keys, and they must renew the server certificate before it expires, so its expiry date belongs on their maintenance calendar.